The AWS Console is the sign-in route to the Claude Console for customers of Claude Platform on AWS, the offering in which Anthropic operates Claude while AWS handles authentication, IAM access control, and AWS Marketplace billing. Once signed in, the customer can view usage, cost, and workspaces in the Claude Console at https://platform.claude.com/.